**A site wants my password while Claude is working in the side browser. A form popped up. Is it safe to use?**

That is the secure sign-in form, which Claude may show when a site in the Claude Desktop built-in browser asks you to sign in. Check the site's address on the form first, then enter your details or decline. The browser fills them in on the site for you.

The form is designed to keep your password out of your conversation with Claude, but some risk remains. If the site displays what you entered, Claude may be able to read it. After you sign in, Claude can also act as you on that site, so decide whether you want that before you submit anything.